To avoid a 400 error when turning off Claude's thinking, send an off value only after confirming that the model supports it. This Python example sends `"disabled"` to Claude Haiku 5.5, which takes it at `high` effort or lower, only when the model's record allows it:

```python
client = anthropic.Anthropic()

model = client.models.retrieve("claude-haiku-5-5")

if model.capabilities and model.capabilities.thinking.types.disabled.supported:
    response = client.messages.create(
        model="claude-haiku-5-5",
        max_tokens=1024,
        thinking={"type": "disabled"},
        messages=[{"role": "user", "content": "Name the capital of Peru."}],
    )
```

The other value is checked with `model.capabilities.thinking.types.between_tools.supported`. Both flags come from `capabilities.thinking.types` in the Models API.